The chatbot lifecycle is an architecture pattern in the Zoom plugin's Team Chat skill that traces a slash command from input to reply. A user types a `/command`, and the app's webhook receives the `bot_notification` event. The user's input is found in `payload.cmd`. The app then processes the command and sends its response through `sendChatbotMessage()`.

```javascript
case 'bot_notification': {
  const { toJid, cmd, accountId } = payload;
  // process cmd, then reply with sendChatbotMessage(toJid, accountId, ...)
}
```